The Docker Compose setup guide for MCP tunnels in Claude Enterprise divides its tasks between an engineer and an Owner. The engineer deploys the tunnel stack on a Linux host and runs the commands in bash or zsh. The Owner, meaning someone with the Owner or Primary Owner role, handles every step inside claude.ai. With the tunnel deployed, the organization's MCP servers are added as connectors. Docker Compose is the route for a Linux host; a Kubernetes deployment sets up the tunnel with Helm instead.